**Q: Reco connector for Claude: read-only, right?**

It is not read-only. Reco's listing in the Claude marketplace says that through Reco's MCP server, which links Claude to your Reco tenant, Claude can take action as well as query data. The two examples it gives are adding comments and updating a role. The impression of a read-only connector is understandable, since the 24 tool names shown on the listing all begin with `list_` or `get_`, such as `list_accounts` and `get_threat_alert`. The description is explicit, though, that Claude's abilities go beyond asking about alerts, posture issues and identities and include making changes like those two.